**Q: I haven't connected a payroll provider. Why won't the payroll-prep skill in Anthropic's Small Business plugin give me a ballpark for employer taxes?**

The skill tells Claude not to estimate employer taxes as a percentage of gross wages. Owners use the total to decide whether payroll clears, and such an estimate looks precise while it can be off by hundreds, exactly the margin that matters when cash is tight. With no payroll provider connected, Claude is told to mark the taxes as not available, show gross wages, and say that gross plus the usual employer share must be in the account:

```
Employer taxes   not available — no payroll provider connected
Gross wages      USD 9,840.00
You will need gross plus your usual employer share in the account by the 20th.
```